**`BUILTIN_TOOL_NAMES` versus a session's actual tools (TypeScript Agent SDK)**

`BUILTIN_TOOL_NAMES` (alpha, Agent SDK v0.3.301 or later) lists built-in tool names, but finding a name there doesn't tell you the session has that tool. `TodoWrite` is listed even though it's disabled by default. To see a session's tools, read the `tools` array of its `SDKSystemMessage`. That array includes MCP tools and lists the Agent tool as `Task`, so map each name through `LEGACY_TOOL_NAME_ALIASES` before comparing it with `BUILTIN_TOOL_NAMES`.

```typescript
// tools: the tools array from the session's SDKSystemMessage
const current = tools.map((n) =>
  Object.hasOwn(LEGACY_TOOL_NAME_ALIASES, n) ? LEGACY_TOOL_NAME_ALIASES[n] : n
);
```